A platform administrator routes hundreds of employees through one gateway to a unit-conversion server that speaks the Model Context Protocol (MCP). Everyone gets exactly the same tools, yet the gateway forwards every listing request upstream because nothing tells it that sharing a copy is safe.

The `cacheScope` field from MCP proposal SEP-2549 (created 2026-04-09, Final) supplies that signal. The value `"public"` declares that the response contains no user-specific data, so any client, shared gateway, or caching proxy MAY store it and serve it to any user. It suits lists of tools, prompts, and resource templates that are identical for all users. The administrator asks the server's author to return this, where `ttlMs` is the freshness lifetime in milliseconds:

```
{ tools: [...], ttlMs: 300000, cacheScope: "public" }
```

Because the proposal is a historical record, both consult the current MCP specification for binding requirements.